# When a Claude Code skill works in isolation and reports back

Some Claude Code skills do their work outside the main conversation and deliver only a summary when they are done. Such a skill gets a fresh, isolated context, where a subagent takes the text of the skill as its prompt and has no view of what was discussed earlier. Which model, tools and permissions that subagent has depends on the `agent` field in the skill's frontmatter. The line that produces this behavior is `context: fork`:

```yaml
context: fork
agent: Explore
```